**Set the files beta once on the Python client?**

*I'm porting cURL calls to the Python SDK for a self-hosted Claude Managed Agents server. I'd like to configure the files beta in one place when I create the client.*

Pass it with each call instead. In cURL, `self-hosted-files-2026-12-09` goes in the `anthropic-beta` header, but in the SDK it belongs on the individual call, such as this listing of a session's files:

```python
betas = ["managed-agents-2026-04-01", "self-hosted-files-2026-12-09"]

for file in client.beta.files.list(scope_id=session_id, betas=betas):
    print(file.id)
```

SDK session calls add the Managed Agents beta for you. File requests without the files beta get a `400` error from your server, and the hosted service refuses that beta, so use it only against your server, where the Files API is in preview.